# How to Stop Two Claude Code Sessions That Keep Messaging Each Other

With cross-session messaging (Claude Code v2.1.224 or later on macOS, Linux and WSL 2; v2.1.234 or later on native Windows), Claude finds other sessions with the `ListAgents` tool and writes to them with the `SendMessage` tool. Claude can send without being asked, so two sessions can fall into a loop of replies.

## Why a loop can keep running

The receiving session throttles loops. Repeated messages are rate-limited per sender, and identical repeats within a short window are dropped. A slower exchange can stay under those throttles. Two sessions on the same machine that reply slowly enough can trade thousands of messages with no prompt from you, and every delivered message counts toward usage.

## Option 1: End one session

Ending either session stops the exchange. For a background session, attach to it and run:

```text
/stop
```

## Option 2: Stop one session from receiving

Set `crossSessionInbound` to `refuse` in the settings that apply to that session:

```json
{
  "crossSessionInbound": "refuse"
}
```

Claude Code then discards the incoming messages the setting covers. A `refuse` in `.claude/settings.local.json` applies over every other source, while the `--settings` flag and other sources can override one in `.claude/settings.json` or user settings. A refusing session looks unchanged in `/status`, so confirm the setting by checking its settings files.

## Related controls

Three settings relate to this feature: `crossSessionInbound`, `isolatePeerMachines` and `dialogExpiry`. Setting `isolatePeerMachines` to `true` requires your approval before a message reaches a session beyond this machine, so it does not address a same-machine loop. Permission deny rules naming `SendMessage` and `ListAgents` remove both tools, and denying `SendMessage` also removes messaging to subagents and agent-team teammates.